**Q: Is there a signup form or a Console setting that turns on self-hosted Claude Managed Agents? I can't find one.**

A: Access to self-hosted Claude Managed Agents is gated, and the way to request it is to contact your Anthropic account team.

Before you send that request, check whether your company already has it. If you belong to a Claude Console organization that already has access, sign in to the Claude Console at https://platform.claude.com and switch to that organization. If none of your organizations has access, the account team is the route.